The Cowork setup checklist on Claude Academy is the planning tool for a Claude Cowork rollout. It helps a rollout team get the fundamentals in place so that their team can start using Cowork. Progress on the checklist is saved in the browser being used. The checklist appears under "Plan your rollout" on the "Set up and govern Cowork" page.